# Worked example: a UI Toolkit app that works locally and fails in production

Suppose a developer's Zoom UI Toolkit app runs correctly on a laptop and breaks after deployment under a subpath. The partner-built Zoom plugin in anthropics/knowledge-work-plugins has a checklist for this moment, the UI Toolkit 5-Minute Preflight Runbook (`skills/ui-toolkit/RUNBOOK.md`), which is meant to be used before deep debugging to catch the most common failures quickly.

The developer starts at the runbook's fast decision tree. It blames a session that won't join on an invalid or missing JWT or bad session config, and a partially broken UI on missing CSS or unsupported feature config. The third branch, "Works local, fails prod", matches this case and points to a basePath/proxy mismatch.

Next come the runbook's two validation commands:

```bash
# 1) Verify token endpoint responds with JSON
curl -sS -i "$UI_TOOLKIT_BASE_URL/api/token"

# 2) Verify app route is reachable
curl -sS -i "$UI_TOOLKIT_BASE_URL"
```

The expected results are valid JSON from the token endpoint and valid HTML from the app route. In this example the second command returns HTML as it should, but the first returns HTML too.

The runbook covers that result directly: when an API returns HTML instead of JSON, re-check the route mapping or the proxy. Because the app is in a basePath or subpath deployment, the developer also verifies the API route URLs and the asset paths, as the runbook's deployment check asks.